Before a board retreat, the chairman of a logistics company wants one question that will push directors past small efficiency ideas. He borrows it from Jaclyn Rice Nelson, co-founder and CEO of Tribe AI, who shared it in Anthropic's case study on her company. She asks customers: "if you were to rebuild your company today with all of the capabilities of AI, would you operate the way you operate today?" Nelson says the answer is always no. The question fits her reason for founding Tribe. She said she saw AI as the future of every business and also saw how hard such new, dynamic technology was to adopt. She started Tribe to fill the gap between the technology coming out of companies like Anthropic and enterprises' ability to get value from it.